"We're on AWS, so it should work," says an engineer at a ski resort who is building a lift-status agent in Go. The plan is a Managed Agents session plus an SDK helper that executes the resort's `get_lift_queue` function. The resort's account reaches Claude through Amazon Bedrock (bedrock-runtime).

The AWS-related offerings differ here. For the tool runner, the SDK helper that runs tools when Claude calls them, Amazon Bedrock and Amazon Bedrock (bedrock-runtime) list one API: the Messages API. Claude Platform on AWS lists two: the Messages API and Managed Agents. All of these entries are beta and cover all models.

That leaves two routes. Staying on Bedrock means using the Go SDK's tool runner with the Messages API, where the runner handles the agentic loop. Keeping Managed Agents means using Claude Platform on AWS (or the Claude API) with the Go SDK's session tool runner.